Deciding how to read a laboratory instrument file comes down to an order of preference when the goal is Allotrope Simple Model (ASM) output. Native parsing through the allotropy library comes first, every time. A flexible fallback parser takes over only for an instrument that allotropy does not support, and PDF-only files go through PDF extraction. This ranking, labeled Tier 1, Tier 2 and Tier 3, is the detection and parsing strategy of instrument-data-to-allotrope, a skill in the bio-research plugin of Anthropic's knowledge-work-plugins repository.